**New to Claude Code settings here. Where does `otelHeadersHelper` go, does it have to be a script file, and how do I change how often it runs?**

`otelHeadersHelper`, which names a command that generates headers for Claude Code's OpenTelemetry exports, is allowed in any settings file: user, project, local, or managed. Nothing is set by default. The value is a string, and it may be either a path to an executable or a shell command line, so a separate script file isn't required.

```json
{
  "otelHeadersHelper": "/bin/generate_otel_headers.sh"
}
```

To control how often Claude Code refreshes the headers, set the environment variable `CLAUDE_CODE_OTEL_HEADERS_HELPER_DEBOUNCE_MS`.